The `pia-generation` skill in the privacy-legal plugin of anthropics/claude-for-legal treats the severity assigned by upstream outputs as a floor. This follows the plugin's cross-skill severity floor rule, kept under `## Shared guardrails` in its CLAUDE.md. For example, if a `use-case-triage` rated an activity high-risk, the Privacy Impact Assessment cannot conclude low-risk without stating why and what changed.